**HTTP hook allowlist ignored in the Agent SDK's `managedSettings`**

*My Agent SDK app passes `allowedHttpHookUrls` with a couple of patterns through `managedSettings`, since that sounded like the place for policy. It seems to have no effect. Why?*

Claude Code ignores an `allowedHttpHookUrls` list that has entries when it arrives through the Agent SDK's `managedSettings` option. Pass the list in the SDK's `settings` option instead.

The key limits which URLs HTTP hooks can target. Its value is an array of URL patterns with `*` as a wildcard, and the shape to supply looks like this:

```json
{
  "allowedHttpHookUrls": ["https://hooks.example.com/*", "http://localhost:*"]
}
```

Because your patterns were ignored, they imposed no limit, and any URL is allowed when the key is unset.